Before each planning meeting, a product manager named Lena copies ticket descriptions and wiki pages into a chat with Claude by hand. The company's JIRA and Confluence sit behind the firewall, and nobody wants to publish them to the open internet just to save her the copying.

A desktop extension removes the copying without publishing anything. Desktop extensions are installable packages for Claude Desktop that run Model Context Protocol (MCP) servers, the connectors between Claude and other systems, locally on the user's machine. They connect to internal wikis, JIRA, Confluence and other systems behind the company's firewall. Those internal resources are reached without being exposed on public infrastructure. With an extension for those systems installed in Claude Desktop, Lena can let Claude reach the tickets and pages where they already live.